A game studio's asset-auditing agent leaves artists waiting through long silent runs of tool calls. Before adding a nudge for status notes, the developer needs to know which models can be used.

The relevant Claude Platform pattern is reminding a quiet agent: count silent steps, then send a turn-scoped system message (an instruction lasting until the next user message) asking for an update. It is in beta under the header `thinking-display-updates-2026-08-18` and supports these models:

- `claude-fable-5-2`, `claude-fable-5-1` and `claude-fable-5`
- `claude-mythos-5-2` and `claude-mythos-5-1`
- `claude-opus-5-6` and `claude-opus-5-5`
- `claude-sonnet-5-6` and `claude-sonnet-5-5`

The studio picks one of these nine IDs for the `model` parameter. Anthropic's own Python example uses `claude-opus-5-6`. The pattern is also eligible for zero data retention (ZDR), with restrictions applying to Covered Models.